`anthropic-ratelimit-requests-*` headers (ending in `limit`, `remaining`, and `reset`) are missing from a Claude Tag API response when the organization's status blocks the request before the rate-limit budget check. One such case is an organization that doesn't have the API, where every request returns `404`. Another is an organization that isn't enabled for changes or has a restricted compliance configuration, which gets an access error. The Claude Tag API is in beta and serves Claude Enterprise organizations only.